# Checklist: Working in a WSL Session in Claude Desktop's Code Tab

On Windows, the Code tab of Claude Desktop can run Claude Code in a WSL distribution. Run through these points when working there.

1. **Read the attachment label.** Click **+** beside the prompt box. Attachments in the Code tab can generally be images, PDFs, and other files, added from this menu or by drag and drop, which is handy for a mockup, a bug screenshot, or a reference document. If your WSL session's menu offers **Add image** in place of **Add files or photos**, it is limited to images.

2. **Use `@` for everything else.** Under that limit, give Claude another file from the session's folder by typing `@` and its filename.

3. **Decide about prompt suggestions.** Once Claude has replied, a proposed next prompt can show up in gray, provided the box holds no text and no attached files. Each one comes from a short background request based on the conversation and is counted against your plan's usage limits or API costs. Turning off **Prompt suggestions** under **Settings > Code** or **Settings > Claude Code** stops them in WSL sessions as well as local and SSH ones, taking effect when each session next starts.

4. **Confirm the requirements for `dontAsk`.** The mode selector lists this permission mode for a new WSL session when `permissions.defaultMode` equals `dontAsk` in server-managed settings or the computer's managed settings. `~/.claude/settings.json` works for local sessions only. WSL requires Claude Desktop v18.57950.0 or later, and third-party providers require v5.11492.0 or later. Keep WSL sessions on before adding a managed settings file on Windows.